Staring at an empty chat box on claude.ai, an immunologist named Mateo knows he wants to move faster but cannot decide how to phrase the request. AI Fluency for Scientists (beta), a Claude Academy course, supplies a prompt pattern with four parts: his role, his field, his own goal and Claude's goal.

```
I'm a [your role] and my work focuses on [your research area]. My goal is to accelerate my work using AI. Your goal is to make me a step-by-step plan.
```

Mateo replaces the two bracketed placeholders, for example with "staff scientist" and "T cell signaling," and pastes the text into the chat. The sentence starting "My goal" says what he wants to achieve, and the sentence starting "Your goal" tells Claude what to produce.